Privacy requests, opt-outs and tickets are covered by a group of five tools available through a Claude plugin for privacy operations. On the ticket side, the names are `search_tickets` and `get_ticket_activity_log`. For requests there are `get_privacy_request_center` and `get_request_policies`, while opt-outs appear in `search_opt_outs`. All five come from DataGrail, whose Claude marketplace listing describes automating privacy tasks with agentic workflows within Claude.